With an hour left before a demo, Daniel wonders whether he can test his whole question-answering pipeline and watch the score as it builds.

The end-to-end evaluation in the Claude Cookbook guide "Retrieval augmented generation" (July 2, 2024) runs over 100 questions and prints running accuracy along the way. The recorded Level 3 run combined summary indexing with re-ranking, with Claude 3 Haiku generating answers and Claude 3.5 Sonnet judging them. Late in the run, questions took roughly 5 to 6 seconds each, and at question 90 it printed:

```
Processed 90/100 questions. Current Accuracy: 0.8000
```

It finished at 0.8100 after about ten and a half minutes. Absolute values will differ on current models. A full run may hit rate limits depending on Daniel's usage tier, and he can consider skipping the full end-to-end evaluation if he needs to conserve tokens.